Before the first file goes out to any given connected app, the user gets a question from Claude. This prompt is tied to the first file sent and to each app separately. It is part of how file transfers with connectors behave, the Claude feature for sending a user's files to supported connected apps and saving files from those apps.